Inspecting how a Zoom Phone account routes calls means reading APIs such as List call queues, Get call queue details, List call queue members, Get call queue recordings, List auto receptionists, Get an auto receptionist, Get an auto receptionist policy and Get auto receptionist IVR. Shared line groups and appearances, call pickup groups, monitoring groups, call handling settings and directory backup routing rules have read APIs as well. The partner-built Zoom plugin in anthropics/knowledge-work-plugins lists these, in its Classic OAuth Scopes reference, under the permission `phone:read:admin`.